**`notifications/subscriptions/acknowledged` in the MCP Tasks Extension**

`notifications/subscriptions/acknowledged` is the notification with which a Model Context Protocol (MCP) server acknowledges a client's `subscriptions/listen` request. Under the Tasks Extension (SEP-2663, created 2026-04-27), its `params.notifications.taskIds` field lists the task IDs that the server has agreed to send task status notifications for, if any.

```typescript
export interface SubscriptionsAcknowledgedNotification extends Notification {
  method: "notifications/subscriptions/acknowledged";
  params: {
    notifications: {
      /**
       * Subscribe to notifications/tasks for specific task IDs.
       */
      taskIds?: string[];
      // Other existing fields...
    };
  };
}
```